Priya manages the accounts in a West Coast territory, and every quarter she spends two evenings pasting CRM exports into slides for her manager. A project in Claude, which keeps files and instructions that every chat inside it uses, can hold last quarter's deck and her stage definitions. With Salesforce connected, she asks for the territory review from a chat in that project.

Her request names the meeting and who attends. It sets the format: nine slides her manager can edit, one chart at most per slide, and titles that state each slide's point. It lists the sources: the open-pipeline, closed-won and closed-lost reports, plus the project's deck and definitions. She also asks for the report name and pull date in every footer, assumptions on the last slide, and a note on the slide wherever a figure is missing or a deal changed forecast category since last quarter.